**`--allowedTools` in a staging deployment job**

`--allowedTools` pre-approves specific tools for a non-interactive Claude Code run. A staging job that runs on a push to main lists the staging MCP server's three tools and nothing else. Its env carries `ANTHROPIC_API_KEY` and the staging token alone, so the dev and production servers receive no valid token and turn the job away.

```yaml
env:
  ANTHROPIC_API_KEY: ${{ secrets.ANTHROPIC_API_KEY }}
  DEPLOY_STAGING_TOKEN: ${{ secrets.DEPLOY_STAGING_TOKEN }}
run: >
  claude -p "Release version ${{ github.sha }} of the claims portal to staging,
  then call status. If the 5xx rate on any endpoint is over 1%, roll back."
  --allowedTools "mcp__deploy-staging__release,mcp__deploy-staging__status,mcp__deploy-staging__rollback"
  --permission-mode dontAsk >> release-notes.md
```